**Q: We maintain an MCP client that still supports sampling. Should we cap how often servers can trigger model calls through us, or is that left to the servers?**

The recommendation is aimed at you. Among the security considerations for Sampling in Model Context Protocol version `2026-07-28`, clients SHOULD implement rate limiting. In Sampling, servers request LLM completions through the client without needing API keys of their own, and the client keeps control over model access, selection and permissions.

Rate limiting sits alongside two other client-side recommendations: user approval controls and respect for model preference hints.

For your planning, Sampling is deprecated as of `2026-07-28`. It stays in the specification for at least twelve months after that revision's release before becoming eligible for removal, and existing implementations SHOULD migrate to direct LLM provider integrations.